**`https` rules for `registry` and `package` in a Claude Code `npm` plugin source**

In an `npm` plugin source in `marketplace.json`, the `registry` URL must use `https`, and a tarball link in `package` is refused when it uses `http`. Both rules have one exception: the registry, or the target of the link, is the installing user's own default npm registry. With any other `http` registry, Claude Code fails the plugin install before npm contacts that registry.